A deployment budget in Claude Managed Agents (beta) is a per-run limit. You pass the optional `budget` object when creating or updating a scheduled deployment, using the shape of a session budget, and the deployment copies that cap onto every session it starts. Amounts are in cents. Because nothing accumulates across runs, a cap of `"2000"` permits up to about $20 USD on each run, not $20 in total.

```json
{
  "type": "limit",
  "max_list_cost": { "amount": "2000", "currency": "USD" }
}
```